A restaurant booking assistant lets Claude call a tool that reserves tables. The developer uses strict tool use, and his loop executes every tool call that it finds in a response. He wonders what the loop should do on the rare occasion when the output fails to match the tool's schema, and he considers patching up the arguments and running the call anyway.

On the Claude Messages API, the rule is to drop that response. With structured outputs or strict tool use, models later than Claude 5.5 can set `stop_reason`, the field that explains why generation ended, to `schema_enforcement_failed`. When that value appears, discard the response and don't run its tool calls. In Python, the check belongs ahead of tool execution:

```python
def calls_are_runnable(response):
    if response.stop_reason == "schema_enforcement_failed":
        return False  # discard the response
    return response.stop_reason == "tool_use"
```